Kofi maintains an agent for a property management firm, and the outside service it calls has issued him a fresh key. He wants the stored secret updated without deleting the credential.

In the Anthropic Terraform provider's `anthropic_beta_vault_credential` resource, `auth.environment_variable.secret_value_wo` is the secret substituted into the agent's outbound requests. It is sensitive and write-only, and it is never returned in responses. Terraform never stores it and so cannot tell when it changes. Its companion `secret_value_wo_version` can be any number and must change whenever the secret changes:

```terraform
auth = {
  environment_variable = {
    secret_name             = "EXAMPLE_KEY"
    secret_value_wo         = "new-placeholder-secret"
    secret_value_wo_version = 2
  }
}
```

Changing the version sends the configured `secret_value_wo` to the API in place. The version number itself is not sent to the API. Setting a write-only argument needs Terraform 1.11 or later.